"Do not silently decide a subjective allocation question" is the instruction for clauses that may or may not allocate IP as intended. In that case Claude must refer the clause for attorney review and set out the factors on each side. This decision call closes a six-part block written for every IP clause, after a plain-English summary, a market reference point for the agreement type, side and jurisdiction, a risk level, the reason it matters, and any needed redline. The format is set by `ip-clause-review`, a skill in Anthropic's claude-for-legal `ip-legal` plugin.